**Q: I clicked No on the Windows permission popup while installing Claude, and the installer said "Administrator access is required to install Claude with full features" and closed. Did I break something, and what if IT won't approve it?**

That is how Claude Setup (ClaudeSetup.exe), the installer for Claude Desktop for Windows, responds when the administrator prompt is declined. It shows the same message and exits if the elevated install fails. Full features include Cowork, whose virtual machine runs through a background service that Windows registers only during an install with administrator privileges.

To get everything, run Claude Setup again with administrator approval on that device. If you can't get approval, you are offered the choice to install Claude without Cowork instead.